`"strict": true` goes at the top level of a Claude API tool definition, next to `name`, `description`, and `input_schema`. It enables strict tool use, which makes tool inputs follow the tool's JSON Schema when the stop reason is `tool_use`. In this JSON definition it is a sibling of the other three properties:

```json
{
  "name": "get_weather",
  "description": "Get the current weather in a given location",
  "strict": true,
  "input_schema": {
    "type": "object",
    "properties": {
      "location": {"type": "string"}
    },
    "required": ["location"],
    "additionalProperties": false
  }
}
```